Before writing a message router for a bike-repair shop's service bot, a developer wants to know how many kinds of input the router must translate. A Claude Managed Agents session accepts six event types from an application, all sent to `POST /v1/sessions/{id}/events`:

- `user.message` delivers a user message, such as a customer's question about a slipping chain.
- `user.interrupt` interrupts the agent while it is running.
- `user.tool_confirmation` approves or denies a tool call that paused for approval.
- `user.custom_tool_result` provides the result of a custom tool call.
- `user.define_outcome` starts a rubric-graded iterate loop.
- `system.message` appends privileged system-level context for the current turn and every later one.

Five of the names begin with `user.`. The sixth, `system.message`, works only when the agent's primary model supports it; Claude Sonnet 5.5 does, and Claude Sonnet 5 does not.